**What changed in Claude Desktop 2.9939.0 for proxied SSH hosts**

Versions of Claude Desktop earlier than 2.9939.0 didn't verify the host key of certain indirectly reached hosts when the built-in SSH client made the connection. From 2.9939.0 on, those hosts are checked in the same way as any host that the client connects to directly. The hosts concerned are the ones whose entry routes the connection through a `ProxyCommand`.